Cloud or self-hosted is a choice with a consequence for Claude Managed Agents sessions on Claude Platform on AWS, though not on the first-party service, where both environment types support the same attachment. The platform provides agents, environments, sessions, scheduled deployments, credential vaults, webhooks, multiagent orchestration and self-hosted sandboxes, plus one feature limited to sessions on cloud environments. Including that feature in a self-hosted session gets the session rejected when it is created. The cloud-only feature is the memory store.